Three strings that name Claude models turn up in the settings of an insurance company's claims assistant, and the intern who inherited the project cannot tell how they relate. A teammate calls one an "alias" and another a "pinned snapshot," then leaves for vacation without explaining either term.

The explanation lives on Claude Platform's "Model IDs and versioning" page, at https://platform.claude.com/docs/en/about-claude/models/model-ids-and-versions. Its subject is exactly those three things: how model IDs, aliases, and pinned snapshots work. A model's own overview page answers a narrower question by listing the ID per platform. Claude Mythos 5, for example, which requires verification through Anthropic's verification programs, is `claude-mythos-5` on the Claude API and `anthropic.claude-mythos-5` on Amazon Bedrock. To learn what kind of name each string in the settings is, the intern reads "Model IDs and versioning" before editing anything.